After hitting limits with MCP tool labels in her scheduling assistant, Beatriz wants to talk to someone, but she has only been posting questions in her company chat, where nobody works on the protocol. She needs to know who runs the relevant community group and where it talks.

The group is the MCP Tool Annotations Interest Group, which studies tool annotations in the Model Context Protocol. Under its charter of 2026-04-20, it has two facilitators serving an initial term: Sam Morrow of GitHub (@SamMorrowDrums on GitHub) and Robert Reichel of OpenAI (@rreichel3). Its Discord channel is #tool-annotations-ig. The charter listed a Discussion meeting for use-case sharing, annotation review and open Q&A, but its frequency and duration were still TBD, so the Discord channel is the concrete place for Beatriz to start.